A data platform architect already runs her company's pipelines on an established system, and leadership asks whether adding AI means starting over somewhere new. Block's path suggests it need not. Block, the company behind Square and Cash App, had vast data resources and wanted employees to reach them regardless of technical background. It built on what it had. Bradley Axen, Block's Principal Data and Machine Learning Engineer, said in Anthropic's case study: "We've worked with Databricks for years as our primary data engineering platform, using their Spark capabilities for our data processing needs." Block then combined those Databricks capabilities with large language models, Claude among them, and with its internally built technology, the AI agent codename goose. The aim was to democratize data access across the organization.